**`ctx.mcpReq.requestState()`**

`ctx.mcpReq.requestState()` lets a TypeScript `tools/call` handler (`@modelcontextprotocol/server` 2.4.0) distinguish the two calls of a Claude file upload under the experimental MCP extension `io.modelcontextprotocol/files`. A return value of `undefined` marks the first call, and any other value marks the second. `requestState` is a string that the server created and Claude sends back unchanged. Below, `firstCall` returns the upload request, `secondCall` is developer-defined, and `declared` holds the call's extension settings.

```ts
const state = ctx.mcpReq.requestState();
return state === undefined
  ? await firstCall(request.params, ctx)
  : await secondCall(request.params, declared, ctx, state);
```